**I teach a few different subjects and came across the Diffit plugin in the Claude marketplace. I assumed it only covers one subject area or a fixed set of standards. Is that the case?**

No, not according to Diffit's Claude marketplace listing. The listing sets no such limit and says the plugin offers "quality supplemental resources and differentiation support for any topic, skill or standard." It names two kinds of help there: supplemental resources for the classroom, and support for differentiation. The scope it gives covers topics, skills and standards alike, so a request can be framed around any of the three. The tagline, "Quality, classroom-ready resources for anything," makes the same broad claim. Both statements are the listing's own description of what Diffit provides.